Code that parses Claude rate limit entries can count on two identifying fields every time: a `type` drawn from the `group_type` query parameter's values and an opaque `id` starting with `rlg_`. It can't count on `display_name`, which only `model_group` entries have. That field holds Anthropic's current label, for example `Claude Sonnet 4.x`, is meant only for display, and may change. These fields live in the Rate Limits API's `group` object, shown here for a batch entry.

```json
{ "group": { "type": "batch", "id": "rlg_01Wn3pBz6kCg9vHtQ7mLxD5a" } }
```